# The Claude Desktop policy for Cowork (local mode) in a HIPAA-ready organization

A Claude Desktop policy is a set of settings that an organization's device management tool installs on each computer. On macOS it arrives as a configuration profile, and on Windows as registry values. An administrator can use a policy to limit sign-in to the organization, to turn off local MCP servers and desktop extensions, and to keep session content out of Cowork monitoring events.

Cowork (local mode) means a Cowork session that runs locally in Claude Desktop rather than in the cloud. Organizations can run it under the HIPAA configuration, which is either the unified setting on Claude Enterprise plans or the earlier configuration for Claude Code (local mode) and Cowork (local mode). For these organizations, Anthropic offers a sample policy with four keys:

| Key | Value |
| :- | :- |
| `forceLoginOrgUUID` | The organization ID |
| `isLocalDevMcpEnabled` | `false` |
| `isDesktopExtensionEnabled` | `false` |
| `otlpContentCapture` | `[]` |

Anthropic recommends the sample as a starting point. The organization remains responsible for deciding what its own environment needs and for confirming that its configuration meets those needs.

Two boundaries matter when an administrator extends the sample. First, the Claude Desktop policy is not the same thing as Claude Code's managed settings. They are separate, and Claude Code's managed settings apply to Cowork as well, so the policy is not the only managed configuration that affects Cowork. Second, the Claude Desktop configuration reference describes third-party deployments, and some of the keys listed there apply only to those deployments. `allowedEgressHosts` and `otlpEndpoint` are two such keys.